# How to sequence an iOS Meeting SDK integration, following the Zoom plugin's guide

These steps come from the Meeting SDK iOS Guide, part of the partner-built Zoom plugin for Claude in the anthropics/knowledge-work-plugins repository on GitHub. The guide addresses iOS integrations of Zoom's Meeting SDK, and its subject runs from init/auth (initializing the SDK and authenticating) through default and custom UI, meeting join and start, and in-meeting features. It gives four numbered recommendations.

1. **Make joining work in the default UI.** The opening goal is a join path that is stable while the app uses the default user interface. This working join path is the baseline for the rest of the project.

2. **Add host-start and advanced features next.** Starting a meeting as host belongs to a later stage, as do advanced features. The guide attaches a condition to both: the baseline must already be stable.

3. **Switch to a custom UI selectively.** In the guide's words, "Move to custom UI only where UX requires it." UX means user experience. Where the experience makes no such demand, the integration stays on the default UI.

4. **Build in diagnostics.** The final recommendation names two kinds of explicit diagnostics to add: one for permissions and one for the audio route.

Suppose a team plans an iOS app that joins meetings, lets a host start them, and might want its own interface. Under this guidance, the team stabilizes default UI joining first and adds host-start afterward. It adopts a custom UI only for the places where the user experience calls for one, and it includes permission and audio route diagnostics.